A plant manager at a bottling factory uses Claude to draft reports, but she wishes the assistant could see what her filling lines are actually doing instead of relying on numbers she pastes in by hand. She wants a link between the chat window and the equipment on the floor.

IronFlock, a connector in the Claude marketplace, is built for that link. Its listing says it connects Claude to industrial machines, IoT (Internet of Things) devices, edge applications and operational data, and that it brings real-world manufacturing insights into AI workflows. In the listing's words, it "brings the physical world into Claude."

To start, she opens the IronFlock page in the Claude marketplace and selects Add to Claude. She also needs an IronFlock account and an API key, since both are required.